**Does order matter between subscribing to a Claude Managed Agents session's events and sending the prompt? I figured the stream replays from the beginning.**

Order matters, because there is no replay. A session's event stream carries only what happens after it was opened, so anything emitted between your message and a late subscription is not delivered on it. The fix is the stream-first pattern: open, then send, then read. In the Ruby SDK:

```ruby
stream = client.beta.sessions.events.stream_events(session.id)

client.beta.sessions.events.send_(
  session.id,
  events: [{
    type: "user.message",
    content: [{type: "text", text: "Summarize the repo README"}]
  }]
)

stream.each { |event| puts event.type }
```

For events from before the stream opened, such as after a reconnect, fetch the history with `client.beta.sessions.events.list(session.id)`.